Five tasks are covered by a single Claude marketplace plugin for Claude Code and Cowork: building filtered lists (build-list), looking up company profiles (enrich-company), looking up individual profiles (enrich-person), ranking decision-makers for an ideal customer (prospect), and checking email deliverability (verify-email). These five components together make up what the RocketReach plugin includes.